**Taking back a message sent too early in a Claude Code cloud session**

A follow-up sent while Claude is still busy in a Claude Code cloud session can be withdrawn, as long as Claude hasn't read it yet. Withdrawing doesn't discard the wording: the text reappears in the message box, ready for changes. After Claude reads it, the message remains part of the conversation. The control for withdrawing is the ✕ shown on the queued message.